**Q: Does the trade study memo from Claude for Manufacturing build up the argument and reveal the pick at the end?**

It does the opposite. In the decision memo specified by the trade-study-report skill, the recommended option is stated plainly in the first line. The Reasoning section explains why, and the skill wants it "grounded in the scored comparison, not restated from scratch." The scored comparison is the table in which the options are rated against the criteria and ranked by weighted total. So the reasoning rests on that existing analysis instead of being a fresh argument written independently of it. The memo's other sections cover the sensitivity finding, the ruled-out options and the residual risks.